Someone who wants near real-time figures on immunizations, respiratory diseases or chronic conditions while working with Claude can look to the PopHIVE dashboards, which also cover hospital capacity, injury/overdose rates and youth mental health trends. The Claude marketplace lists a plugin that opens access to this dashboard data, and its name is PopHIVE Public Health Data.